**Plaid Developer Tools lists four tools, correct? What are the exact names?**

Correct. The Plaid Developer Tools listing in the Claude marketplace names four tools under its "Tools" heading, in this order:

- `plaid_debug_item`
- `plaid_get_link_analytics`
- `plaid_get_usages`
- `plaid_list_teams`

Every name starts with the prefix `plaid_` and is written in lowercase with underscores. Two of the four use the verb `get`, one uses `debug` and one uses `list`. Note that `plaid_get_usages` and `plaid_list_teams` end in plurals, while `plaid_debug_item` ends in the singular `item`. The plugin they belong to is described as a way to monitor, debug and optimize a Plaid integration.